**I'm a bit confused about Tribe AI and Anthropic. Who is whose customer here?**

The relationship has run in both directions. Anthropic's case study describes Tribe AI as both an Anthropic partner and a Claude customer. CEO Jaclyn Rice Nelson added that Anthropic was one of Tribe's early customers and that Tribe had been using Claude since the beginning. She summarized the history this way: "Tribe has gone from working for Anthropic, to working with Anthropic, to working with Anthropic's customers." Being a Claude customer also shapes how Tribe delivers its work, since the case study says Tribe proves everything on itself first and then brings those proven patterns to customers, combined with deep AI expertise.